`external_key.failed` can't be counted on to report one particular failure: that of your default workspace's customer-managed encryption key, when this key encrypts the name, description, or signing secret of the receiving endpoint. In Claude API organization webhooks (beta), such an endpoint might miss every event until the key works again, and the failure event for that same key is among them.